**Q: CI runner slows to a crawl whenever the Claude agent works on it. Shell tool involved. Cause?**

Check whether several shell commands are running at the same moment. Claude's latest models run independent tool calls in parallel, and that includes bash commands, which can even bottleneck system performance. Overlapping commands in your runner's logs would point to this.

You can steer the behavior with a prompt. This sample line reduces parallel execution:

```text
Execute operations sequentially with brief pauses between each step to ensure stability.
```

It asks Claude to take operations one after another and to leave a short pause between steps, in place of starting them together.